Lucía renamed the resource type for her team's telemetry export from the preview version to the regular one. The plan now says it will destroy the existing destination and create another, which she did not intend.

Anthropic Terraform provider 0.3.0 (2026-12-16) added `anthropic_telemetry_destination` and its data sources alongside `anthropic_beta_telemetry_destination`. Switching between them while keeping the same destination takes three edits:

1. Change the type in the block and in its references.
2. Remove `betas`.
3. Add a `moved` block from the old address to the new one.

Lucía skipped the third. Without the `moved` block, Terraform plans to destroy the destination and create another. The block needs Terraform 1.8 or later. If her team is on an older Terraform, she can leave the configuration as it was for now, because the beta type stays available.